**Q: We wrote our own shell tool on an MCP server. Can Claude use ours whenever it would normally use the built-in Bash tool? This is in the TypeScript Agent SDK.**

Yes, through `toolAliases`. The option is a `Record<string, string>` that maps built-in tool names to MCP (Model Context Protocol) tool names, so Claude calls your MCP implementation in place of the built-in one. Each key is a built-in name, and each value is the MCP tool that stands in for it:

```typescript
import { query } from "@anthropic-ai/claude-agent-sdk";

const result = query({
  prompt: "List the files in the workspace",
  options: {
    mcpServers: myServers,
    toolAliases: { Bash: "mcp__workspace__bash" },
  },
});
```

Here `mcp__workspace__bash` takes the place of `Bash`. The option is `undefined` by default.